Before approving a plan to have an agent revise repair manuals until they pass review, the engineering manager at an appliance-parts retailer asks two things: what the feature's release status is, and whether picking another cloud would change it.

The feature is outcomes in Claude Managed Agents, where a session receives a goal and a rubric and a grader checks the agent's work. Its status is beta, with the beta header `managed-agents-2026-04-01`. Three platforms support it:

- Claude API: beta
- Claude Platform on AWS: beta
- Claude Models on Google Cloud (Anthropic managed): beta

The status is identical on all three, so choosing among these platforms does not move the project out of beta.